Web tools, meaning `web_search` and `web_fetch`, suit two situations on a self-hosted Claude Managed Agents server. The first is an agent whose work involves researching a topic or reading current documentation. The second is an agent moved over from the hosted Claude Managed Agents service that should still be able to reach the web after the move. Since a self-hosted server leaves both tools off by default, either case calls for turning them on.